An everyday use case on the Claude API, whether still a pilot or already scaling up, fits Standard, which is what requests get by default. A job that runs asynchronously and has no urgent deadline, or one better kept apart from normal capacity, fits Batch. An organization that bought a capacity commitment while commitments were still sold also has Priority Tier, which is closed to everyone else. Together these three options are Anthropic's service tiers, a legacy feature for balancing cost predictability, performance and availability.